**I assumed the Resolume Arena MCP Server could only switch effects on and off in a composition I'd already built by hand. Is that right?**

No, it does more than that. The Resolume Arena MCP Server, Resolume's official server for letting AI assistants control Arena, is meant for building compositions as well as managing them. Effects are one part of it: you can ask the assistant to apply an effect or remove one. It can also load sources, and it can change a composition's structure by adding and removing layers, columns and groups.

All of these actions are requested through natural language. You could, for example, ask the assistant to add a layer, load a source and apply an effect, then later ask it to remove a column. The server needs Resolume Arena 7.26 or later.